A chief of staff at a digital health startup is planning a pilot of an AI teammate and asks where companies further along began. Anthropic's September 14, 2026 article says Insight Health, Tennr, and Medallion all started with Claude Tag, the beta product that brings Claude into Slack, in the same place. They used engineering, product, ops, or recruiting channels and attached only one or two connectors, the links that give Claude access to tools and data sources. They also worked in open threads rather than DMs, so that the whole team could review the work and pick up context. Admins can support that pattern by disabling DMs and scoping connectors per channel.